**Project sharing in Claude: plans and access levels**

Sharing a Claude project needs a Team or Enterprise plan. The access levels to assign are Can edit and Can view. Give Can edit to whoever owns the project's files and Can view to everyone else, because editors can also change who has access. Every person the project is shared with can open its files, so leave out payroll detail and anything else those people shouldn't see.